**CVP credential rule for Anthropic's first-party API and Console**

The Cyber Verification Program (CVP) credential rule for Anthropic's first-party API and Console prohibits static or long-lived API keys. The ban is not limited to programmatic calls: it includes interactive access to Claude Console, Claude for Enterprise, Claude Code, and other Anthropic application surfaces. It applies to the Red Team Access level, and it applies to the Defense Access level by the Cutoff Date of December 15, 2026.